**Requests going to an unexpected Google Cloud region**

Months ago, Amara set the region variable for Sonnet 4.5 so that her team's Claude Code traffic on Google Cloud's Agent Platform went to the region she had picked. After an update, she finds Sonnet requests arriving in `us-east5` instead.

The variable that counts has changed. Claude Code 2.1.332 (November 25, 2026) changed `sonnet` requests (those using the short `sonnet` model alias) and background requests on Agent Platform to read `VERTEX_REGION_CLAUDE_5_5_SONNET`. With only the `4_5` variable set, these requests go to `CLOUD_ML_REGION` or to `us-east5`. The same release pointed the `sonnet` alias on Agent Platform at Sonnet 5.5.

Amara fixes it by setting `VERTEX_REGION_CLAUDE_5_5_SONNET` to the region she wants. That one variable covers both the `sonnet` requests and the background ones.